**Stored expiry times versus elapsed time during a refresh**

Renewing a Linked billing customer's tokens in the Claude Platform OAuth beta raises two timing questions, and Anthropic's Python sample answers each with its own clock. When do the new tokens expire? That takes a Unix timestamp noted before sending, plus `expires_in` for the access token or `refresh_token_expires_in` for the refresh token; the timestamp is `int(time.time())`, kept as `issued_at`. Is it still early enough to resend after a lost answer? That takes elapsed seconds since the first request, which come from `time.monotonic()`.

```python
time.monotonic() - started > SECOND_REQUEST_DEADLINE_SECONDS  # too late to resend
```